**Running self-hosted Claude Managed Agents on Kubernetes. How does an OAuth client secret file get into the server pods for `oauth_exchange`?**

Through a Kubernetes Secret. Put any client secret in it, together with the certificate files that the `oauth_exchange` credential supplier uses, and name that Secret in the server chart's `server.extensionFiles.secretName` value. The files are then available under `/run/cma-server/extension-files/`, so `cert_file`, `key_file`, and `secret_file` need to point to their paths in that directory. For a certificate and key stored as `client.pem` and `client.key`, the callback's `auth` setting becomes:

```yaml
auth: { type: mtls, cert_file: /run/cma-server/extension-files/client.pem, key_file: /run/cma-server/extension-files/client.key }
```

Give `secret_file` a path under the same directory when you use a client secret.